**I already pay for Claude Pro through the website, and a coworker just gave me a Pro gift subscription. Is it wasted on me, since I have that plan?**

It isn't wasted. For a Claude Pro subscriber who subscribes on the web, redeeming a Pro gift extends the existing Pro subscription by the gift duration, so the gifted time is added to the plan you already have. This applies to web subscriptions. Someone with an active subscription through the iOS App Store or Google Play Store has to wait until that subscription ends before redeeming a gift. A Max gift behaves differently for a web Pro subscriber: it upgrades the account to Max for the gift duration, and Pro resumes afterward.